To find out how many tokens a raw HTTP call to the Claude Messages API used, look in the JSON response itself. Piping the response through `jq -r '.usage.input_tokens'` gives the input count, and `jq -r '.usage.output_tokens'` gives the output count. For instance, where `$response` holds the body that cURL returned:

```bash
echo "$response" | jq -r '.usage.input_tokens'
echo "$response" | jq -r '.usage.output_tokens'
```

The two fields are therefore `usage.input_tokens` and `usage.output_tokens`.